**An unenforced policy can still stop reviews**

Automatic reviews from Code Review, a Claude Ship agent, can stop on GitHub pull requests even before an approval policy is enforced. The trigger is that each changed file lies under a directory with a policy file and no rule covering those files lists `claude/code_review`. Enforcement makes no difference to this behavior in Claude Approvals (public beta for Team and Enterprise organizations): it holds for enforced policies and equally for the trial setting that only reports what the policy would decide, called observe mode.